**When a query refuses to start because of `onFailure`**

A Claude Agent SDK query that can't honor `onFailure: "block"` on a hook matcher (TypeScript from v0.3.317; `on_failure="block"` in Python from v0.2.177) fails at startup before any prompt is sent. One cause is a session that was already running and didn't register your hooks. Starting a new session fixes it, and the error contains `did not register your hooks`. The other cause is a Claude Code that lacks support for the option. Updating Claude Code or dropping the option resolves that case, whose error contains `does not honor`.